**Q: P4 in the ticket-triage skill is only for cosmetic glitches, yes?**

It's broader than that. In the ticket-triage skill of Anthropic's customer-support plugin, P4 (Low) is the level for minor inconveniences generally. Cosmetic or UI issues that don't affect functionality belong there, and so do feature requests and enhancement ideas, general questions or how-to inquiries, and issues that have simple, documented solutions.

P4 is the lowest of the skill's four priority levels, P1 through P4. Its SLA (service-level agreement) expectation is a response within 2 business days, with resolution at normal pace.